**After configuring an agent in Console, I assumed I'd have to open a terminal or a separate playground to run it. Correct?**

No, the test happens on the same page. The Claude Console's builder for Claude Managed Agents (beta) includes an inline session runner, a built-in way to run a session against the agent you just configured. With it you do three things:

- start a test session directly,
- send messages to the agent,
- watch the event stream from that session.

None of this requires writing code or leaving the page where you set up the agent. Code is for the later step, when the agent works as expected and you create sessions through the API using the agent ID and environment ID copied from Console.